**Keyless Foundry for the Claude Office add-in**

Keyless Foundry is a configuration of the Claude Office add-in's direct Foundry connection in which each user authenticates with their own Microsoft Entra identity. Normally that connection takes the resource's static `azure_api_key`. The keyless form leaves that key out and sets `gateway_auth_source=entra` alongside `azure_resource_name`, using the `claude-for-msft-365-install` plugin's manifest script:

```bash
node "${CLAUDE_PLUGIN_ROOT}/scripts/build-manifest.mjs" office manifest.xml \
  azure_resource_name=<your-foundry-resource> \
  entra_sso=1 \
  graph_client_id=<your-app-guid> \
  entra_scope=https://cognitiveservices.azure.com/.default \
  gateway_auth_source=entra
```

If a manifest contains both `azure_api_key` and `gateway_auth_source=entra`, the key is ignored.